An event planner has built up many short web addresses across past conferences. This week she needs a new one for a registration page, has to find and change an existing one, and wants to clear out a pile left over from last year's events.

The Linkly connector for Claude, which ties Claude to the Linkly link-management and analytics platform, has seven tools for links. A new short link comes from `create_link`. For finding existing ones there are `list_links`, `search_links` and, for one specific link, `get_link`. Changes go through `update_link`. Removal has two tools: `delete_link` for a single link and `batchDeleteLinks` for a batch, which suits last year's leftovers. That last name is written in camel case, unlike the other six, which use underscores. All seven operate within her authenticated Linkly workspace.